On her laptop, a student named Leila has written a server that runs as a local process. She hopes that Claude can start it up on her machine and put it through tests.

The MCPJam connector for Claude will not do that part. It accesses hosted project resources, and it does not launch local stdio servers on the user's computer. Its reach is the user's MCPJam project: the saved MCP servers, evaluation suites, runs, results and traces kept there. Leila should not expect adding the connector to start her stdio server for her. She can use it for the hosted side of her work, provided that she has an MCPJam account and access to a project, both of which the connector requires.